Anthropic's Enterprise AI Transformation Guide walks through how to implement the company's three-step approach: lay the foundation, launch a pilot, and scale impact. Its foreword lists three things covered in the process. These are identifying high-impact use cases specific to an organization's industry, building effective business cases that secure cross-functional support, and driving AI upskilling and adoption across the organization.